Remote MCP is the type of Model Context Protocol (MCP) server that is hosted on the internet. Its use cases are web services and cloud applications. A remote server offers Claude its capabilities in the same three forms as any MCP server: tools, resources, and prompts. What separates it from local MCP is location, since a local server runs on the user's device.